Two Slack channels were cleared from Claude Tag on the same afternoon at a 3D-printing bureau. A week later, one appears in the developer's inventory under an unfamiliar ID, and Claude no longer knows the client's material preferences. In the other, Claude hasn't said a word.

Inheritance explains the difference. A removed channel has no settings of its own, so it takes whether Claude is on from a source such as its Slack workspace, and removal never changes that value. Where the value is on, the next mention gets an answer and sets the channel up again with a new ID, no settings of its own, and none of the deleted memory. Where it is off, Claude stays off.

In the Claude Tag API (beta, Claude Enterprise organizations only), requests with the old ID return `404`.